**The `version` of a Claude Code marketplace plugin**

A plugin's `version` is the value a maintainer changes to release a new build through a Claude Code plugin marketplace, the catalog defined in `marketplace.json`. Claude Code computes a version for each plugin, reading `plugin.json` first and the plugin's marketplace entry second. A user receives a new copy only when that computed version differs from the one already installed. One exception applies: a plugin loaded in place from a marketplace added from a local path ignores the version string.